An IT administrator at a logistics firm rolls out Claude Desktop on 3P to dispatch staff. The company's Conditional Access policies in Microsoft Entra ID are device-based, and she wants the app's sign-in to satisfy them without sending people to a web page or having them type a device code.

Claude Desktop on 3P can run the Entra ID sign-in through the operating system's native identity broker, the built-in Microsoft sign-in component, in place of a browser or device code. Brokered sign-in lets the app satisfy device-based Conditional Access policies. She enables it per feature. For the Microsoft Foundry inference provider, for example, she sets `inferenceFoundryAuthFlow` to `broker`. The broker exists on Windows and macOS but not on Linux, and the Entra ID app registration and the devices both need preparation first.